Carlos, who runs a food truck in the US, realizes he skipped an estimated tax payment earlier in the year. He asks how much he is behind and what the late charges will be.

Anthropic's Small Business plugin addresses this in its tax-season-organizer skill, which prepares tax material for the owner's accountant. If a due date has already passed unpaid, the skill tells Claude to name that date and show the catch-up amount on its own line, separate from the next payment.

Late charges are handled differently. Claude is told to flag that penalty and interest apply but never to estimate them, because they go to the accountant. Carlos gets a catch-up figure and a warning, and takes the penalty question to his CPA. If no quarters are left in the year, the amount is due with the return.